The `handoff` skill of Anthropic's On-Call Kit, which guides Claude in writing the weekly on-call handoff, sets discipline for both bad and quiet weeks. A preventable repeat is never to be softened; the skill's example of plain wording is "2 auto-reverts, both preventable." If the week was quiet, Claude is told to say so in two lines and stop. The reason the skill gives is that "Padding a quiet week erodes trust in loud ones."